# Review checklist: integration settings in Claude for Government

Use these checks when reviewing a proposed change to connectors and other integrations in the Claude for Government Admin Console.

- [ ] **Is this the tenant's first time setting Connectors?** If so, the tenant Config page will require the tenant admin to say whether organizations may set their own value. Release 2026.10.14.1 introduced that requirement for **Connectors**, **Telemetry endpoint** and **Telemetry headers**; before it, **Connectors** lacked the choice.

- [ ] **Does the sign-in provider restrict the OAuth redirect?** Some providers accept it only on a registered port or host. For those, fill in **Callback port** and **Callback host** in the connector's **OAuth (pre-registered app)** option under Config > Integrations. Both fields came with release 2026.10.14.2, and the Compliance API records them.

- [ ] **Should Claude find people or list teams in Microsoft 365?** The Microsoft 365 connector's **Read access** list under Config > Integrations has included these permissions since release 2026.09.30.1:

  ```
  People.Read
  Team.ReadBasic.All
  Channel.ReadBasic.All
  ```

  They let Claude search for people and list a member's teams and channels. Confirm that members run Claude Desktop 1.32885.1 or later, which the permissions require.

- [ ] **Is terminal access in the intended state?** **Terminal panel tools**, added under Integrations in release 2026.10.07.1, is on by default. It permits Claude to run commands in the Terminal panel of Claude Desktop's Code tab and to open, list or stop its tabs. It stays off for as long as Shell commands is off.